A connection, in Claude Platform OAuth linked billing (beta), is the record that ties a customer's Claude organization to a user profile. Its identifier is the `connection_id`, which has the form `ocon_…`. The user profile, whose ID has the form `uprof_…`, lives in the app owner's own organization, and the app owner creates one for each customer in order to link them. The act of linking is what creates the connection.